**Q: We have no routing data anywhere, neither a connector nor a file. What does data-consolidate do about that, and does it affect quoting?**

In that case the data-consolidate skill in Claude for Manufacturing names the `routings` tab of its dataset as missing and does not leave it empty, because an empty routings tab reads as "this part has no operations." The same rule holds for the `operation_actuals` tab.

Quoting is affected, and the skill tells Claude to say in one line which quoting rungs are lost. Without routings, the `quote-build` skill starts at closed-job actuals. Without either routings or actuals, it starts at a geometry-derived or first-principles estimate.